**Q: We have a live connector and an export file that both cover the same records, but the IDs barely line up. I'm guessing data-consolidate makes me choose one instead of blending them?**

That is what it does. When a connector and an export cover the same entity, the data-consolidate skill in Claude for Manufacturing checks how far their keys overlap before joining. Zero or low overlap tells it they are not two views of one system. Claude then asks which is authoritative, or reads the *Source of truth* line in the plant profile, joins only that one, and sets the other aside by name. It never merges the two, and it never reports every record of one as unmatched against the other.